Telling a stakeholder that a renewal is "tracked" or that someone "set a reminder" is a factual claim, and it needs evidence before it goes into a contract summary. The evidence is an output from the `renewal-tracker` skill, found in the outputs folder or the matter folder, naming this counterparty or agreement. Only after finding it may Claude write "I've added it to the tracker." The rule comes from `stakeholder-summary`, the skill for business-facing contract summaries in the commercial-legal plugin of Anthropic's claude-for-legal repository.